Anthropic's daily check, the trigger for `external_storage.failed` and `external_storage.recovered` in Claude API organization webhooks (beta), covers two sets of customer-owned storage buckets. One is every bucket that a workspace uses for Sealed Safety Data. The other is every bucket in the `draining` status, meaning that workspaces have stopped using it. For a bucket that receives only Transcripts and Safety Cases, don't rely on these events.